Paths shaped like `/v1/{endpoint}` and `anthropic-beta` headers can both be used from an AWS account, with beta features passing through subject to some feature limitations. The credential is an AWS IAM (SigV4) signature or an API key specific to the platform. The host that accepts such Claude API requests is `aws-external-anthropic.{region}.api.aws`, with an AWS region in place of `{region}`, and it belongs to Claude Platform on AWS.